**Q: I spend half my week clicking around the nCino Mortgage console setting up new hires and moving people between branches. Which of those chores could I hand to Claude with the nCino Mortgage Admin MCP plugin?**

Both of the chores you mention are covered. The Claude marketplace listing for nCino Mortgage Admin MCP names four kinds of work that administrators can do by talking to Claude: onboarding loan officers and team members, adding and updating state licenses, assigning people to branches and regions, and restructuring the org. Each of these happens through conversation instead of clicking through the console. You could, for example, ask Claude to onboard a new loan officer, add that person's state license, and assign them to a branch.